**`FileChanged`**

`FileChanged` is the Claude Code hook event that fires when a watched file changes on disk. Its `matcher` field specifies which filenames to watch, separated by `|`. When building the watch list, Claude Code splits the value into literal filenames and does not evaluate it as a regex. This hook watches `.envrc` and `.env` in the working directory:

```json
{
  "hooks": {
    "FileChanged": [
      {
        "matcher": ".envrc|.env",
        "hooks": [
          {
            "type": "command",
            "command": "direnv export bash > \"$CLAUDE_ENV_FILE\""
          }
        ]
      }
    ]
  }
}
```